**How many beta headers does a threaded request need?**

One is enough for the thread feature itself. Features that have not yet become part of the standard Claude API, whether experimental features or new model capabilities, are reached by sending a beta header. Keeping a conversation on the server across Messages API turns, the feature named message threads, is in that group. A request that includes, for example,

```json
"thread": {"type": "create"}
```

needs the header `message-threads-2026-08-12`, and threads list no other required header.